Innovative competitors can win market share through better digital experiences and operational efficiency wherever an industry still leans heavily on legacy systems. Four sectors are in that position: manufacturing, retail, healthcare and pharma, and financial services. This list and the reasoning behind it appear under the heading "Industries ripe for disruption" in the Code Modernization Playbook published by Anthropic.